**Is the earlier version of Claude Security still available?**

No. A Claude changelog entry dated November 23, 2026, marked "Deprecated", states that Anthropic has retired the earlier version of Claude Security. You can no longer open it, and you can no longer start scans there. The entry applies to Enterprise accounts. By that date, most projects in Claude Enterprise organizations had moved automatically to the latest version of Claude Security, although some projects were not moved.